The launch-your-agent skill, which helps a founder build on Claude Managed Agents, gives Claude an order for getting the API key in place. Claude first checks whether `ANTHROPIC_API_KEY` is already set in the shell, and if so copies it into `.env` without printing it. Otherwise Claude pre-creates `./my-agent/.env` with the Write tool, since a shell `> .env` redirect is typically permission-blocked, runs `chmod 600` on it, adds it to `.gitignore`, and has the founder paste the key in using the file's absolute path. The only hard rule is that the key never lands in the chat or an exported transcript; if it does, the founder is told to rotate it.